**The `speed` field in your own refusal retry**

When your code retries a refused Claude API fast mode request on another model, `speed` decides how the retry runs. Delete it to retry at standard speed. Keep it only where you have fast mode on the fallback model, and include any beta that it needs. If the retry uses a credit token, note the asymmetry: deleting `speed` keeps the token valid, and adding `speed` does not.